`createLineChart(canvasId, labels, datasets)` is the line chart function in the build-dashboard skill of Anthropic's data plugin (knowledge-work-plugins). It builds a Chart.js chart of `type: 'line'` that accepts multiple datasets. Border colors cycle through an array named `COLORS` via `COLORS[i % COLORS.length]`, and the background is the same color with `'20'` appended. The remaining per-dataset settings are fixed, except `fill`, which follows `ds.fill` and otherwise is `false`.

```javascript
borderColor: COLORS[i % COLORS.length],
backgroundColor: COLORS[i % COLORS.length] + '20',
borderWidth: 2,
fill: ds.fill || false,
tension: 0.3,
pointRadius: 3,
pointHoverRadius: 6,
```